**Agent created, environment created, CSV uploaded. Could someone show the whole Go struct that ties them into one Claude Managed Agents session?**

Fill four fields of `anthropic.BetaSessionNewParams` and pass it to `client.Beta.Sessions.New`. `Agent` refers to the existing agent by ID through `OfString`, `EnvironmentID` names the environment, and `Resources` mounts the file. `AsyncTools` is a union too: the empty struct in `OfEnabled` switches async tools on.

```go
session, err := client.Beta.Sessions.New(ctx, anthropic.BetaSessionNewParams{
    Agent: anthropic.BetaSessionNewParamsAgentUnion{
        OfString: anthropic.String(agent.ID),
    },
    EnvironmentID: environment.ID,
    AsyncTools: anthropic.BetaManagedAgentsSessionAsyncToolsParamsUnion{
        OfEnabled: &anthropic.BetaManagedAgentsSessionAsyncToolsEnabledParams{},
    },
    Resources: []anthropic.BetaSessionNewParamsResourceUnion{{
        OfFile: &anthropic.BetaManagedAgentsFileResourceParams{
            FileID:    file.ID,
            MountPath: anthropic.String("/data.csv"),
        },
    }},
})
```

Agents are persistent, so store `agent.ID` and reuse it for later sessions; creating the agent belongs in setup, outside the request path.